**How do reviewers at Brian Impact Foundation see what Claude produces, and how is that different from the way they used to work?**

Reviewers get the information through a custom web app, part of the foundation's Claude-powered BEES platform (Benevolence Enhancing Expert System). The app is designed to make it easy to review everything about a prospective candidate or applicant, including various kinds of information that might help the foundation understand the person's work as an innovator. Previously, according to Anthropic's customer case study, reviewers had to conduct laborious manual searches to gather information about each prospective fellow. Project director Soomin Syd Kim said of the change: "This is really huge in terms of improving efficiency in resource allocation."